**Mixed server and client tool calls on Claude Opus 5.6**

Mixed tool calls, meaning a server tool and a client tool invoked within a single response, come up more frequently with Claude Opus 5.6 than with Claude Opus 5.5. This is a behavior difference, one that can affect an application even when the API returns no error. It's relevant to applications that supply both kinds of tool, and those should review their tool loop when they migrate.